**Q: My server is already published in the MCP Registry. Why can't anyone find it when they search in Claude?**

The open MCP Registry doesn't feed Claude's discovery, and neither does any other outside listing. A connector becomes discoverable inside Claude only through a listing in Anthropic's own directory.

Once listed, it is a directory connector: users can find it by browsing, by searching, and through Suggested Connectors, where Claude recommends it in chat. It shows up as a named card with a logo. Without a listing, people can still add your MCP server by URL as a custom connector, but it gets no in-product discovery and Claude labels it as custom.